At a property management company, Carlos has perfected a twelve-step prompt for turning inspection notes into the firm's standard report. It lives in a shared document, and colleagues in other offices paste in outdated copies.

Skills fit this situation. In Claude, Skills are reusable instruction sets that teach Claude specialized workflows and domain expertise. Carlos can build a custom Skill in either of two ways: through natural conversation, describing the workflow to Claude, or through manual configuration.

Getting it to the other offices is a matter of provisioning. An organization, such as one on Claude Enterprise, can deploy Skills across teams and manage an organizational skills catalog, which gives the inspection workflow a managed home. For larger rollouts, Anthropic suggests considering a lightweight Center of Excellence, an internal group that curates prompts, Skills, and playbooks.